**Does `is_shared: true` in the artifact analytics mean the artifact is public? One of ours was only opened up to two teammates.**

No, shared is broader than public. In Get Artifact Activity responses from the Claude API (`GET /v1/organizations/analytics/artifacts`), `is_shared` says whether the artifacts in a bucket have ever been shared. A Claude Code or Cowork artifact counts as shared once anyone beyond its creator may open it. That covers named members, the whole organization, or anyone with the link, so a Claude Code or Cowork artifact opened to two teammates lands in a shared bucket. For Claude Code and Cowork artifacts open to anyone with the link, read `published_artifacts_created_count` instead.